The server address and key for a library's book-recommendation agent are pasted into six Python files, and every change means editing all six. With self-hosted Claude Managed Agents, the environment can hold both values. The Anthropic SDK and the `ant` CLI read the address from `ANTHROPIC_BASE_URL` and the server API key from `ANTHROPIC_API_KEY`, so the client needs no arguments:

```python
from anthropic import Anthropic

client = Anthropic()
```

Run from a terminal where both variables are exported, this client talks to the library's server, and so does any `ant` command, such as `ant beta:agents list`.

That terminal should be reserved for the server. Claude Code and `docker compose` read the same two variables, so neither belongs there. The developer opens a separate terminal for them.